**Measuring Claude Cowork adoption**

To judge how widely Claude Cowork is used in a Team or Enterprise organization, an owner can look at the share of users who have had at least one session. The number of sessions each day and the counts of people active daily, weekly and monthly fill in the picture. These organization-wide figures are on the Cowork page of Analytics, reached through Analytics > Cowork.